# Models and managed agents: the two things the Claude API reaches

One RESTful service at `https://api.anthropic.com`, the Claude API, gives a developer's code access to both Claude models and Claude Managed Agents. A program might send a message to Claude, or it might run an agent session in a managed cloud sandbox.

## Talking to a model

Conversational work goes through the Messages API. A `POST /v1/messages` request sends messages to Claude.

## Files and skills

The Files API (`POST /v1/files`, `GET /v1/files`) uploads and manages files for use across multiple API calls. The Skills API (`POST /v1/skills`, `GET /v1/skills`) creates and manages custom agent skills.

## Running a managed agent

Three APIs serve Claude Managed Agents, and all three are in beta. Each one answers a separate question.

| Question | API | Endpoints |
| --- | --- | --- |
| How is the agent configured? | Agents API | `POST /v1/agents`, `GET /v1/agents` |
| What sandbox template do sessions use? | Environments API | `POST /v1/environments`, `GET /v1/environments` |
| How does the agent actually run? | Sessions API | `POST /v1/sessions`, `GET /v1/sessions/{id}/events/stream` |

An agent configuration defined through the Agents API is reusable and versioned. An environment is a sandbox template for agent sessions. A session is stateful and runs in a managed cloud sandbox. The Messages, Files and Skills APIs are not among the beta APIs, while the Agents, Environments and Sessions APIs are.